**When the existing setup should stay**

Devon supports a marketing agency whose Claude add-in already receives Foundry credentials automatically from a bootstrap endpoint. Half the staff work in Excel and Word in a browser. He is tempted to turn on console sign-in this afternoon.

He should wait. If the Claude for Microsoft 365 add-in gets gateway or Foundry credentials from Microsoft Entra ID or a bootstrap endpoint, members who sign in to the organization managed in the Enterprise Admin Console stop using that setup. The step to take first, where possible, is setting up Microsoft sign-in, which connects the add-in with the work account signed in to Office.

If that isn't possible, or members use Excel, PowerPoint, or Word on the web as Devon's colleagues do, the admin keeps the existing setup and leaves sign-in off. With sign-in on, those members may need a token or key that doesn't renew.